Orders are piling up at an online florist whose delivery-planning tool has been offline during a database recovery. Every container appears to be up, and the shop manager wants the tool reconnected right away. The developer wants a quick check before saying yes.

After a database restore of self-hosted Claude Managed Agents, the check is to start a session and ask the agent to run a command. Until then, the clients, meaning the applications that send requests to the deployment and that were stopped before the backup was loaded, stay stopped.

The outcome decides the next step:

- **The command runs:** start the clients again.
- **The command doesn't run:** keep the clients stopped and troubleshoot the deployment.

The developer opens a session, asks the agent to list a directory, sees the listing come back, and only then restarts the delivery-planning tool.